**One session ID, several conversations**

A developer building a dashboard for Claude for Excel treats each session identifier as one chat. Then he finds a single value covering prompts about two unrelated topics.

In the telemetry that Claude for M365 sends to a custom OpenTelemetry collector, `session.id` is a random identifier the add-in generates when the task pane loads. A new one replaces it when the chat is cleared, for example when the user starts a new chat, deletes all chats, or signs out. Opening an earlier chat from the history list keeps the current value, so one `session.id` can span several chats, and his dashboard should not count the values as conversations.

Custom collectors are available to Claude Enterprise organizations and to direct-provider deployments on Amazon Bedrock, Google Cloud Vertex AI, Microsoft Foundry, or an LLM gateway.